**Signing the Anthropic Terraform CLA transfers ownership of my contributions to Anthropic, correct?**

That is mistaken. Under the Anthropic Terraform project's Individual Contributor License Agreement (CLA) v2.2, you reserve all right, title and interest in and to your contributions. The one exception is the license that the agreement itself grants, which goes to Anthropic, PBC and to recipients of software that Anthropic distributes. What Anthropic and those recipients receive is therefore a license to your work, while everything outside that license remains reserved to you as the contributor.